**Q: Year-end is coming up and my manager asked me to find positions sitting at a loss so we can harvest them. We use TRES Finance. Where do I start, and what else is that report good for?**

Start with Cost Basis Stack Per Wallet, the TRES Finance report that lists individual tax lots. For tax-loss harvesting, you look for lots with negative unrealized gains. The catalog in the `tres-report-advisor` skill of the TRES Finance plugin for Claude Code lists five more use cases for the same report: FIFO/LIFO verification, impairment testing (ASC 350), fair value reporting (ASU 2023-08), IFRS (IAS 38) and lot-level audit. Keep in mind that it shows lots rather than the current wallet balance.